**I thought that once Claude Science was on, every answer would run through it. Claude just replied to my stats question like normal. Is it broken?**

Not necessarily. Claude chooses when to use the Claude Science plugins, so having them on doesn't mean each reply will use them. When it answers without them, say the name in your message, for example: "Use Claude Science to compare these two groups."

If you added the **Claude Science** plugin, make that request in a new chat. Before you send the first message there, select **+** in the message box. If **Science** is one of the options you see, select it and then send your message. Claude Science is in beta and needs a paid Claude plan.